**When the event loop stops: stop reasons in a Managed Agents async tools client**

Claude Managed Agents is in beta (header `managed-agents-2026-04-01`). With its async tools, a client can message an agent while one of the agent's tool calls is still open. The Python client from the async tools tutorial starts the custom tool `deploy` once the event for the call comes in, sends the agent a request for a release note in the meantime, and delivers the deploy result when it is ready. One session therefore yields the draft without waiting for the deploy to end.

Such a client has to decide when to stop reading the session's event stream. A `session.status_idle` event carries a stop reason, and this branch of the loop examines it:

```python
case "session.status_idle":
    # At requires_action, a call waits on you, so keep reading
    if event.stop_reason.type != "requires_action":
        print(f"Session idle: {event.stop_reason.type}")
        break
```

Three cases follow from this code.

- At `requires_action`, a call is waiting on the client, so the turn is not over. The loop continues, and this value never appears as the program's closing line.
- At `end_turn`, the agent's turn is finished. The program has already printed the agent's messages, and `Session idle: end_turn` is the last line of a normal run.
- Any other value after `Session idle:` means that the session went idle for a different stop reason, and the line names that reason.

A fourth situation involves no stop reason at all: the stream can end early. The tutorial program does not deal with that failure, and an application that adopts the client has to add handling for it. The program also skips checking each call's permission outcome, so it is suitable only for tools on `always_allow`, the default for a custom tool created through the API.